**How to enable terminal login on a self-hosted Claude Managed Agents server**

Single sign-on lets people call a self-hosted Claude Managed Agents server with tokens from an OpenID Connect (OIDC) identity provider. Terminal login builds on it: developers sign in through that provider and then run the `ant` CLI under their own identity. The setup has four steps. The administrator registers an application and adds it to the issuer entry, and each developer logs in and points `ant` at the server. This guide covers the administrator's two steps.

1. **Create the application.** In the identity provider, register a native ("public") application. It has no client secret, uses the authorization code grant with PKCE, and has the redirect URI `http://127.0.0.1/callback`. Some providers need another redirect URI.

2. **Extend the issuer entry.** An issuer entry is the item under `auth.issuers` in the server's settings file that describes one identity provider. Give it two more fields, `login_client_id` and `login_scopes`:

```yaml
auth:
  issuers:
    - name: okta
      issuer_url: https://login.example.com/oauth2/default
      audiences: [api://cma-server]
      login_client_id: 0oa1b2c3d4e5f6g7h8i9
      login_scopes: [openid, cma-server.access]
      roles:
        - group: cma-admins
          role: admin
        - group: "eng-*"
          role: developer
```

Choose the scopes by looking at `audiences`, which holds the values that a token's `aud` claim can carry. `login_scopes` must name the scopes that your provider needs before it issues a token with one of those values, here `api://cma-server`. Restart your servers after saving the file.

The registration has a second use. The console on your server signs people in through this same application, although console sign-in has further setup of its own.